**Telling apart two 400 errors on a batch check**

An on-call engineer, Dele, gets paged because the job that watches a retailer's bulk Claude requests began failing with HTTP 400. The alert records only the status number, which doesn't tell him what went wrong.

The Claude API's Retrieve a Message Batch endpoint (`GET /v1/messages/batches/{message_batch_id}`) lists two error codes, both returned with HTTP status 400:

- `claude_code_key_creator_not_member`
- `organization_on_hold`

Because the status is the same for both, Dele needs the response body: the code appears as the value of `error.details.error_code`. He changes the monitor to log that field. His handler should not assume these are the only failures, since this endpoint, like any method of the Claude API, can also return the general HTTP errors.